With a launch two days away, Amara, who runs a small ticketing site, is being pushed to skip her usual rules and bolt on an opaque fraud tool nobody on the team understands. She wants safeguards she can read, reverse and keep even when time is short.

The listing for "What If the Detective Built This," a Claude marketplace plugin by Lex, describes a review covering three things that fit her worry. It names "plain means you can inspect and undo instead of a black box," "one small prepared check per known threat," and "the standing rules held under the deadline." A black box is a mechanism whose workings can't be examined. According to the listing, Amara gets this review by asking to have the Detective take a look.